Debt shows up in two places on the balance sheet Claude builds for an initiating-coverage model. Current debt is one of five current liabilities, alongside Accounts Payable, Accrued expenses, Deferred revenue and Other current liabilities. Long-term debt heads a shorter list of three non-current liabilities that also contains Deferred taxes and Other non-current. After each list is subtotaled, a Total Liabilities row appears. This arrangement comes from the Step 6 template in the Financial Modeling task of the initiating-coverage skill, part of the equity-research plugin in Anthropic's anthropics/financial-services repository.